`strict: true` is the setting that enables strict tool use on the Claude API. You add it to your tool definitions, and it has the inputs Claude sends follow each tool's schema. Those inputs are the `input` object inside a `tool_use` block, and the schema is the tool's `input_schema`. It is relevant when Claude's calls have been invalid, for example because required parameters were missing.